**A reply to a customer's AWS engineer about the EFS setup files**

*A customer's engineer wrote to a platform that runs on Claude: "I found a CloudFormation template and a Terraform file for the Enterprise Frontier Safeguards (EFS) bucket in Anthropic's documentation. The header explains how to deploy. Can I run one now, or paste its trust policy into our own stack?"*

Please do neither. Those two files are published so that people can read them. They cover the seven-role setup for a customer-held Amazon S3 bucket and spell out the full policy of each role, which makes them the right material if you want to study the permissions before anything runs.

They are not working files, though. Wherever Anthropic's AWS organization ID belongs, the published copies contain `o-xxxxxxxxxx`. A setup built from them fails **Test setup**. Copying a trust policy out of them is ruled out as well.

You are right that both headers describe a deployment. Disregard those instructions when they appear in the review copies, in the CloudFormation version and the Terraform version alike.

The only file for you to run comes from the **Connect storage** dialog box, at its Create in AWS step. The commands there already include our organization ID and your user profile ID. Use the published copies for your review, then run the file from Create in AWS.